**The missing effort setting**

Ibrahim is setting up an automated security review for new pull requests and wants to adjust the effort level. He opens the model picker and finds no levels to choose from.

He is creating a Claude Code cloud scheduled task, a research preview feature. Its model is chosen in the prompt input's model selector, and Claude uses that model on every run. For a Claude Code task, if the selected model offers effort levels, **Effort** in the same selector shows the current level, and selecting another level changes it.

Ibrahim sees nothing because the selector is on its **Default** option, which offers no levels. He selects a specific model that offers effort levels, checks **Effort**, picks the level he wants and continues with the rest of the dialog.